**Where the cost of a huge session lands**

Amara manages the budget for a small studio. One developer on a Max plan uses Opus 4.6 in Claude Code with a very large working memory, and another on Pro does the same. She wants to predict which sessions add charges beyond the subscriptions.

Both are using extended context, Claude Code's 1 million token context window, which Opus 4.6 reaches through its `[1m]` variant. Billing follows how the plan grants access. Where extended context is included with the subscription, its usage stays covered by that subscription. Where the plan reaches it through usage credits, the tokens are billed to usage credits.

So the Max developer's Opus 4.6 1M sessions are covered, while the Pro developer's draw on credits. Had the Max developer chosen Sonnet 4.6 with 1M context, that would be billed to credits too, as on every subscription plan.